An insurer's engineering group already has a Claude workspace set up for zero data retention through Enterprise Frontier Safeguards (EFS), one of the Claude API's three data handling arrangements, whose EFS ZDR offering is in beta. A new team building a prior-authorization assistant wants to reuse that workspace for patient files, reasoning that it looks like the strictest option available.

That reuse is ruled out. EFS is not a HIPAA-eligible service and is not covered under a Business Associate Agreement (BAA). Protected health information (PHI) must not be sent to a workspace that uses EFS.

The arrangement built for PHI is HIPAA readiness, which takes a signed BAA and a HIPAA-enabled organization, and which does not also require ZDR. The team should send patient files only through eligible Claude API features under that arrangement and keep them out of the EFS workspace.